**Q: Workflows are enabled on my agent, I think. How do I influence when it kicks one off, and where do I see that it did?**

First confirm the setup for the dynamic workflows beta that Claude Managed Agents released on October 9, 2026. Send the `managed-agents-2026-04-01` beta header and set the agent's `multiagent` field to:

```json
{"type": "multiagent_20261001", "workflows": {"type": "enabled"}}
```

Timing is guided through the agent's system prompt: tell the agent there when to start a run, for example when it receives hundreds of documents to review. A workflow run is the server's background execution of the program the agent wrote. To watch one, read the session's event stream for `workflow_run.*` events.